A Claude account registered to the invited email address used to be the prerequisite for accepting an invitation to an artifact. If the invite went to an address the recipient didn't use with Claude, their regular account could not accept it. That was the rule for Claude's Artifacts feature until the December 10, 2026 update, which allowed existing accounts to accept invites to artifacts owned by Pro, Max, or Ultra plan users, subject to company domain restrictions.